**`/vendor-review` with procurement connected**

When a procurement connector (the placeholder `~~procurement`) is connected, the `/vendor-review` skill in Anthropic's Operations plugin takes two additional steps. It pulls current contract terms, spend history and renewal dates, and it compares pricing against existing vendor agreements. The skill is published in the anthropics/knowledge-work-plugins repository on GitHub, and these steps apply only when that connector is present.